**Design note: rolling out an authorization server route on Argo CD clusters**

*Context.* Our MCP tunnel for Claude Enterprise runs on two clusters, deployed from the Helm chart through Argo CD. We are adding a route, a named mapping from a tunnel hostname to an internal address, so that Claude can reach our private OAuth authorization server.

*Scope of the rollout.* The route has to be added on each cluster or host that runs the tunnel stack, so both clusters get the same steps. Argo CD's automated sync is turned off while we perform them. The last step on each cluster is applying the change to the running tunnel stack.

*Route target.* A route is not limited to the OAuth paths. It opens each path on its internal host and port to Claude and to any process able to reach the proxy. We have an address that serves only the OAuth endpoints, so the route points there instead of at the server's general address.

*Shared proxy settings.* The proxy has one set of settings for all routes, kept under `gateway.config` in chart values (a Docker Compose deployment keeps them in `config/mcp-proxy.yaml`). Anything changed for the authorization server therefore affects our MCP servers, and we retain what they need. Our values already have an `upstream` key, which we extend. Dotted names describe nesting, so `upstream.tls.include_system_cas` is written under `gateway.config` as:

```yaml
upstream:
  tls:
    include_system_cas: true
```

*Egress policy.* Both clusters have the chart's egress policy on, which means the authorization server also needs an entry in the top-level value `networkPolicy.egress.mcpServers`. One cluster already has entries. The other has an empty list and relies on the default rule that allows all pods in the release's namespace. Because the first entry ends that rule, we add our other servers to that list together with the authorization server.